On a single day, an employee at a Claude Enterprise organization might send chat messages, work with files and artifacts, open pull requests from Claude Code, and run a Cowork session. Daily metrics for that person span chat (also conversations and projects), Claude Code (also sessions, commits, lines of code, and tool actions), Chat and Cowork unified (chat activity and Cowork sessions), and other Claude products. The Claude Enterprise Analytics API returns them as its user activity data.